**Q: I've maintained CI rule sets before, and they tend to lag behind new features. If the Claude Code CLI adds a new kind of plugin source, are the validate-plugins checks blind to it until someone updates them?**

They are designed not to be. The `validate-plugins` action in anthropics/claude-plugins-community applies a set of security and policy rules, called invariants, to the entries of a Claude plugin marketplace. These invariants are shape-agnostic: they are applied to whichever fields are present on an entry's `source`. As a result, new source kinds added by the CLI are hardened automatically. Invariant I9 shows the approach, since it requires all string fields under `source` to contain no shell metacharacters rather than naming particular fields.